**How many demos were opened to anyone with a link**

Sales engineers at Noor's company build demos with Claude Code and send some to prospects as links. Noor, their manager, has been counting every shared item as a prospect-facing demo, and the number looks too high.

She needs `published_artifacts_created_count` from the Claude API's Get Artifact Activity endpoint, `GET /v1/organizations/analytics/artifacts`. In each response row, this field counts how many of the artifacts created on the requested day have been published. For Claude Code and Cowork artifacts, published means open to anyone with the link. The `is_shared` flag is broader, since it also covers artifacts opened to named members or the whole organization. The published figure never exceeds `artifacts_created_count` in the same row, so dividing one by the other gives a share of at most 100%. A row with 12 created and 3 published means a quarter were published.